# Post-incident review: an expired short-term key on Claude Platform on AWS

**Background.** A team used a reporting tool that supports bearer-token authentication but cannot sign requests with AWS Signature Version 4 (SigV4). Claude Platform on AWS, which Anthropic operates and customers reach through an AWS account, has an option for this case. Instead of provisioning a long-lived key in the AWS Console, you generate a short-term API key from AWS credentials and hand it to the separate process. LLM gateways and serverless functions fit the same pattern.

**Setup.** The team used AWS's Python token generator (`aws/token-generator-for-aws-external-anthropic-python` on GitHub; `-js` and `-java` repositories cover JavaScript and Java). The library reads AWS credentials through the standard provider chain and returns a time-limited token, sent as `Authorization: Bearer <token>`. A long-running Python helper reused that token through the beta `AnthropicAWS` client, which accepts it exactly like a Console-generated key:

```python
from token_generator_for_aws_external_anthropic import TokenGenerator
from anthropic import AnthropicAWS

token = TokenGenerator(region="us-west-2").get_token()

client = AnthropicAWS(api_key=token, aws_region="us-west-2")
```

**What went wrong.** These lines ran once, at startup. The token expired well before the team expected, and the client kept holding it.

**Causes.**

1. The team treated 12 hours as guaranteed. Twelve hours is the default, and the lifetime is capped at the lesser of the requested duration, the expiry of the AWS credentials behind the token, and 12 hours. Their credentials expired sooner, and that shortened the token's life.
2. They assumed the SDK would renew the key. It does not refresh short-term keys automatically.

**Fix.** When a token expires, the job now generates a new one, constructs a new `AnthropicAWS` client with it, and gives the reporting tool the new value.